Two squads at an online furniture retailer have each uploaded returns-handling instructions for their agents. One developer wants a friendlier label on hers and has drafted a scheme of random suffixes in case the other squad picked the same label.

The suffixes are unnecessary. When creating a custom skill (an uploaded directory with a `SKILL.md` file) for Claude Managed Agents (beta), the label is the optional `display_name` field. It is spelled `displayName` in Java and PHP and `DisplayName` in C# and Go. An explicit value can run to 255 characters and doesn't need to be unique within the workspace, so both squads can use "Returns handling".

Leaving the field out also works: the display name then comes from the `name` field in `SKILL.md`. Agents reference a custom skill by its `skill_*` ID.